**Checking whether an image host works with the MCP Registry**

The domain at the start of an image reference shows whether the MCP Registry (in preview) currently accepts the image. Supported domains are `docker.io` for Docker Hub, `ghcr.io` for GitHub Container Registry, `quay.io` for Quay.io, `mcr.microsoft.com` for Microsoft Container Registry, `*.azurecr.io` for Azure Container Registry, and any `*.pkg.dev` domain for Google Artifact Registry. An MCP server image stored on one of these can be published under the Docker/OCI package type.